**Q: The marketing lead I'm writing for has no idea who our Privacy Officer is. Surely the commercial-legal stakeholder-summary skill can skip that name in the escalation status list to keep things simple?**

A: It can't. The skill, in Anthropic's claude-for-legal repository, tells Claude not to omit a named approver from the escalation reconciliation on the grounds that the stakeholder wouldn't recognize the name. It acknowledges that business stakeholders often do not know who the Privacy Officer or CISO is, and treats that as beside the point. The reconciliation, which compares the approvers a contract review named with the escalations actually routed, is internal-facing. Its reader is the lawyer sending the summary, who needs to know whether all the routing is done. An unrouted Privacy Officer therefore stays on the list.